Inconsistency errors are a concern for workflows that call Claude at scale. One way to cut them down is to limit what any single prompt is asked to do, so that it handles only one subtask of a larger, complex task. A developer who restructures a Claude API workflow along these lines is chaining prompts, and fewer inconsistency errors across the scaled workflow is the benefit of that technique.